**`prefix_binding_mismatch` and Claude Fable 5.2**

`prefix_binding_mismatch` entries are what to look for when testing code that builds the Messages API `messages` array itself against `claude-fable-5-2`. On Claude Fable 5.2, editing earlier turns invalidates the thinking blocks that come after the changed content. A later request that sends an invalid block back gets a 400 error, or the API drops the block if `prefix_mismatch_behavior` is `"drop_block"`. Fix every `prefix_binding_mismatch` entry that the test shows, and keep the conversation history append-only, adding new turns without altering old ones.